Without an MCP server on hand, you can still try out a Claude Platform MCP tunnel (research preview) installed with Helm. A few lines of Python using `MCPServer` are enough:

```python
from mcp.server import MCPServer

mcp = MCPServer("hello-server")


@mcp.tool()
def hello(name: str = "world") -> str:
    """Say hello to someone."""
    return f"Hello, {name}!"


if __name__ == "__main__":
    mcp.run(transport="streamable-http", host="0.0.0.0", port=9000, stateless_http=True)
```

The chart's `values.yaml` then routes to port 9000 of the Kubernetes Service fronting this sample, which is called `hello-mcp`:

```yaml
gateway:
  config:
    routes:
      echo: http://hello-mcp:9000
```